Orders came back at odd prices this morning, response times were slow, and the head of electronic trading wants to know why without letting an automated tool alter anything. Anthropic's guide "The AI Investment Firm" describes a use case for this moment, which it calls investigating execution problems.

The trigger is that fills, latencies or P&L look wrong. An agent is given read-only access to three things: logs, tick data and configuration. It gathers the evidence from those and ranks the likely causes. Because its access is read-only, the agent can inspect the records but cannot change them. The head of trading ends up with an ordered set of probable explanations and the evidence behind them, which the guide says helps engineers diagnose incidents faster.